`2026-10-21` as the default API version in a Claude SDK or `ant` CLI release means that the release sends the API key as `Authorization: Bearer`. Microsoft Foundry clients are the exception and do not do this. A proxy or gateway that reads only `X-Api-Key` misses the key, which results in 401 `authentication_error`. Change the gateway so that it reads `Authorization`.